An online map publisher is assembling its own container image for a tile-styling agent and has all the packages installed. What remains is the setup that runs ahead of the worker, the process that executes a session's tools. The release archive of self-hosted Claude Managed Agents supplies it as two scripts in `image-build/`, each installed under a new name and made executable. With the unpacked archive as the build context:

```dockerfile
COPY image-build/with-repositories.sh /usr/local/bin/cma-with-repositories
COPY image-build/with-egress.sh /usr/local/bin/cma-with-egress
RUN chmod +x /usr/local/bin/cma-with-repositories /usr/local/bin/cma-with-egress
```

`cma-with-repositories` clones one session's repositories. `cma-with-egress` points the session's tools at the egress gateway, if the server runs one. Both go in front of the worker's command, as in `cma-with-egress cma-with-repositories ant beta:worker run ...`. An image that runs the archive's `kubernetes/sandbox/worker.sh` skips that last step, because the script starts the worker that way.